A podcast producer named Kofi is building a Zoom app for recorded interviews. His plan is to place the guest's video and the host's video side by side inside one frame, and he has started from the camera mode example in the partner-built Zoom plugin for Claude.

Camera mode cannot do this. In the Zoom Apps Layers API, `drawParticipant`, the call that draws a meeting participant's video, is limited to the user themselves in camera mode. Immersive mode, which controls the entire meeting view, can draw any participant, so Kofi's two-person layout needs immersive mode. In camera mode the call draws one's own video, as in the example, where `rtWidth` and `rtHeight` are the virtual camera frame size:

```javascript
await zoomSdk.drawParticipant({
  participantUUID: myUUID,
  x: 0, y: 0,
  width: rtWidth, height: rtHeight,
  zIndex: 1,
  cameraModeMirroring: true
});
```